**Answering passengers about their own flights**

An airline wants passengers to type questions such as "Can I change my seat on tomorrow's flight?" and get an answer from an assistant built on Claude. The team would like the feature to count as non-promptable, one of two classes on Claude Platform, the other being promptable.

An airline support assistant is non-promptable, on the grounds of limited output, when it is built with these limits:

- Answers are drawn only from the airline's flight data, its policies, and the passenger's bookings.
- Each answer is checked against those sources before it is displayed.
- Other requests are declined.

Passengers may still ask in their own words. So the team should restrict the sources, add the check ahead of display, and have the assistant decline something like a request for a poem.